`default` is supported on every type that Claude structured outputs accept. There are seven of those basic JSON Schema types: null, boolean, number, integer, string, array, and object. The list serves JSON outputs and tools with `strict: true` alike. An integer field with a default looks like this:

```json
{ "type": "integer", "default": 1 }
```

On Claude 5.5 and earlier models, certain schema rules and limits are not the same.